**When the clone address doesn't work inside your network**

A Claude Code self-hosted runner receives each repository address from the control plane in HTTPS form, carrying the hostname of your git host. GitHub Enterprise users see the hostname they entered for the GitHub Enterprise integration on claude.ai. That address may be unusable from a private network, so the runner can rewrite it before cloning. The flags for this are `--git-host-rewrite` and `--git-ssh-rewrite`, and each can be passed more than once. An operator who needs to control the whole checkout uses a `checkout` lifecycle hook. Self-hosted environments, which run cloud sessions on runners in your network, are a public beta for Team and Enterprise plans.